**Q: Fresh clone, ran `claude --worktree feature-auth`, and Claude Code quit with an error. What did I miss?**

Check whether you have trusted that directory yet. An interactive Claude Code session started with `--worktree` in a directory you haven't trusted exits with an error. Run plain `claude` in the directory once, accept the trust dialog, and then start the worktree session:

```bash
claude
# accept the trust dialog, then exit
claude --worktree feature-auth
```

Non-interactive runs are an exception. With `claude -p --worktree` you can skip the trust step, but that exception disappears when you also pass `--restricted`. In that case, accept the trust dialog first, just as you would for an interactive session.